Elena practices employment law at a small firm with several client companies. One client reports that an employee starts leave next week. She needs to record it, see which other leaves need attention, and move between clients' matters.

The Employment Counsel Plugin (`employment-legal`) in Anthropic's anthropics/claude-for-legal repository offers three skills for this:

```
/employment-legal:log-leave
/employment-legal:leave-tracker
/employment-legal:matter-workspace
```

Running `log-leave` adds the new leave to the leave register, the plugin's record of leaves. Running `leave-tracker` checks open leaves for deadline alerts and required decisions.

The third skill, `matter-workspace`, manages matter workspaces through the options new, list, switch, close and none. It is for multi-client private practice only, which describes Elena's firm. An in-house lawyer who serves a single employer would use the two leave skills and skip this one.